**anthropic-sdk-php REVIEW.md on duplicated logic and missing tests**

The `REVIEW.md` instructions in anthropics/anthropic-sdk-php, the repository of the Anthropic SDK for PHP, mark as "Important" a fix made to one copy of logic that exists more than once. They also mark a behavior change with no test that fails before it and passes after. A third item is a hand-written list of fields, variants or names that generated code also carries, where a missed member would cause a bug, with no tripwire test, meaning a test that catches the missed member.